`'use client'` and `dynamic(..., { ssr: false })` are the two Next.js solutions that the Zoom plugin's framework-integrations guide lists for keeping the Zoom Video SDK (`@zoom/videosdk`) on the client side, where the SDK must run. A Next.js app can use either one. The guide's App Router example page opens with the directive:

```tsx
// app/video/page.tsx
'use client';

import { useEffect, useState, useRef } from 'react';
import ZoomVideo, { VideoClient, Stream, VideoQuality } from '@zoom/videosdk';
```